Building a custom role that opens claude.ai's Security posture page, and then attaching it to a group, both happen in one place. The role's **Admin permissions** tab holds the relevant rows: **Owner access**, and, where the organization has it, **Security posture** with its **Can view** and **Can manage** settings. The result reaches only members with the **Custom** role type. All of this is done under **Organization settings** on the Roles settings page, https://claude.ai/admin-settings/roles.